A `document` block is a type of content block in Claude API messages, and API version `2026-10-21` restricts where it may appear. Placing one directly in a message whose role is `assistant` makes the request fail validation with a 400 `invalid_request_error`. The error is not retryable, so the `messages` array has to be changed so that no `assistant` message directly contains such a block.